A wine-pairing assistant built on Claude has a test script that writes a row to `results.jsonl` for everything, including calls that died with an API error. After a restart, those broken cases never run again, and the developer cannot see why.

Resume logic in an eval runner skips any `(case, rep)` key, meaning one case at one repetition, that already has a row in `results.jsonl`. An error row in that slot makes the case look finished, so a harness failure must never occupy it.

Where the failure class is stored depends on the outcome. A graded outcome such as a refusal belongs in `results.jsonl`, with its class in `grade` or in the row's `meta`. A harness failure, such as an API error after retries or a grader crash, can go in an errors sidecar file, `errors.jsonl`. The slot then stays empty, and the next resume runs the pairing case again.